Marcus automates server chores with Claude Code and PowerShell. One long command halts with the note `could not fully check your permission rules`, and he starts hunting for a looser setting that would wave it through.

He can stop hunting. Claude Code doesn't auto-approve PowerShell commands that carry this flag, and they sit alongside the other actions that permission modes (the settings for what Claude can do without asking) leave unapproved. What Marcus does next depends on what Claude Code did with the command. If it shows a permission prompt, he reads the command and approves the prompt if he trusts it. If Claude Code denies the command, he asks Claude to reword it, for example by typing "That PowerShell command was denied, please reword it."